**Running a team checklist deep into a session**

Rafael's team keeps its code-review checklist as a Claude Code skill. He is two hours into a refactor and is tempted to paste the checklist by hand, suspecting that invoking the packaged version will rewrite Claude's setup and make the whole conversation reprocess.

Invoking it is fine. Claude Code skills and commands inject their instructions as user messages at the point of invocation. Nothing earlier in the conversation changes, so the prompt cache, which lets the API reuse the unchanged start of each request, is kept.

One exception is worth checking first. A skill or command whose `model` value applies can be a model switch for that turn, and a model switch triggers a slow, uncached turn. Rafael can look at whether the review skill has a `model` value before he runs it.